Section 5.3 of the NIH-FDA Phase 2/3 clinical trial protocol template gives customizable example text on caffeine and alcohol. Participants are asked to abstain from caffeine- or xanthine-containing products (e.g., coffee, tea, cola drinks and chocolate) for "[x hours]", a number the writer specifies, before the start of each dosing session. For alcohol, the example period is 24 hours before each dosing session. Both restrictions continue until after the final pharmacokinetic (PK) and/or pharmacodynamic sample is collected. Anthropic's clinical-trial-protocol skill in the anthropics/healthcare repository includes this template.